**One end-of-week recap for a Slack channel**

When people need one post that covers the week's decisions, open items, and things waiting on someone, Claude can write it every week. Name those three categories along with a time and a timezone, because schedules run in UTC:

```text
@Claude every Friday at 3pm Pacific, post a digest of this week in this channel: what got decided, what's still open, and anything waiting on someone.
```

This is the weekly channel digest, one of the routines you can set up in Claude Tag.